**`auto` can add model requests on Bedrock**

`auto`, the default permission policy for the agent toolset and MCP toolsets in Claude Managed Agents on Amazon Bedrock (beta), may involve more model traffic than the agent's own work. To evaluate a tool call under this policy, the service can send extra model requests. AWS operates and bills the product on Bedrock, and the Charges section of AWS's guide to Claude Managed Agents explains how it charges for those requests.